After a supplier moved production to another building without telling anyone, a quality manager decides that future suppliers must give warning, allow visits, keep their records and keep batches separate.

The Claude for Manufacturing plugin's supplier-quote-request skill lists four quality clauses, or conditions a supplier must meet to ship a part, that cover these points. Change notification obliges the supplier to notify before changing process, sub-tier supplier or location. Right of access obliges it to permit audits by the plant, the plant's customer and the regulator. Record retention obliges it to hold records for a stated period, so the request has to name the period. Lot traceability obliges it to maintain lot identity through its process, and the skill notes that this is what makes the plant's own lot traceability possible.